A database administrator named Farid wants to extend Claude Code for his team and does not know where to begin. The Quick Start in Anthropic's plugin-dev toolkit lays out three steps for a first plugin, each done by asking a question. First he plans the structure by asking "What's the best directory structure for a plugin with commands and MCP integration?", and the plugin-structure skill guides him. Second, if needed, he adds MCP (Model Context Protocol) integration by asking "How do I add an MCP server for database access?", and the mcp-integration skill provides examples and patterns. Third, again only if needed, he implements hooks by asking "Create a PreToolUse hook that validates file writes", and the hook-development skill gives working examples and utilities.